`client.beta.environments` in the Python SDK manages Claude Managed Agents (beta) environments, the sandbox configurations that sessions run in. It offers `list`, `retrieve`, `archive` and `delete`:

```python
environments = client.beta.environments.list()
env = client.beta.environments.retrieve(environment.id)
client.beta.environments.archive(environment.id)
client.beta.environments.delete(environment.id)
```

The last three take the environment's ID. An archived environment becomes read-only, and no new sessions can use it.